An agency owner has one developer who spends much of each month keeping a tangle of self-built connections between Claude and external services alive. Client projects slip while he fixes integrations, and the owner wants to know what would actually change if they built things differently.

What Model Context Protocol (MCP) changes is who does the work. With MCP, someone else has already implemented the tools, meaning the schemas and functions that Claude uses to reach a service. Those tools come packaged in MCP servers, which act as interfaces to outside services and handle the heavy lifting of connecting to them. The agency's developer connects the application to MCP servers for the external services it needs, and he no longer maintains a complex set of integrations for those services himself.